A platform engineer at an edtech company keeps a wiki page listing when each workspace first got a ceiling on its Claude API spending. People forget to update it, and he would rather generate it from a system record.

That record is in the Compliance API activity feed. `GET /v1/compliance/activities` includes a `workspace_spend_limit_created` activity whenever a workspace-level API spend limit is created. Filtering with `activity_types[]=workspace_spend_limit_created` returns just those events. Besides an `actor` and an optional `created_at`, each one can carry five specific fields: `limit_action`, `limit_usd`, `request_source`, `tagged_spend_limit_id` and `workspace_id`. All five are optional and may be null, so his generator should print a blank cell when one is absent. This type concerns API spending for a workspace; Claude Code limits appear under `workspace_member_spend_limit_created` instead.